A general Claude.ai security issue that is unrelated to the Model Context Protocol (MCP) falls outside the scope of the security policy for anthropics/claude-ai-mcp. That GitHub repository is for announcements and community feedback about MCP integration in Claude.ai, and its SECURITY.md file lists such general issues as out of scope, alongside issues with the MCP protocol specification and issues with third-party MCP servers.